The stack's proxy, `mcp-proxy`, is the component of a Claude Enterprise MCP tunnel that connects to your MCP servers. It makes those connections at runtime. No fixed port applies to it: the port and protocol are whatever you configured in your routes. That differs from `tunnel-client` and `setup`, whose connections to Anthropic use 443 TCP.